A two-person team is building a research assistant for real estate brokers. Neither founder wants to operate the servers that keep an agent's reasoning-and-action cycle going. They would like their web app to send a request and show results as they arrive.

Managed Agents fits this team better than hosting the Claude Agent SDK. With the Agent SDK, they would run a long-lived `claude` CLI subprocess for each agent on their own infrastructure. With Managed Agents, Anthropic hosts the agent loop. The founders' application sends events and receives streamed results, using either the client SDKs or the REST API.

The deciding question is whether the agent loop itself has to run on infrastructure you operate. If it does not, Managed Agents is the alternative to consider. If it does, host the Agent SDK yourself.